Three people at a small architecture firm need to plan a team retreat. They want an assistant to draft the agenda where all three can see it, but the firm's Slack workspace is already crowded with channels, and nobody wants another one for a task that will be over in a week.

A group DM, which is a Slack direct message among several people, covers this case. On October 2, 2026, Anthropic's Claude changelog announced that Claude Tag now works in Slack group DMs, so a few people can share a task with Claude without creating a channel. The three planners add Claude as one of the people when they create the group DM, and one of them mentions @Claude with the request for an agenda. The announcement marked Claude Tag as a beta on Team and Enterprise plans.